Hannah, a data analyst at a large retailer, tries to log in from Claude Code and the sign-in page stops her with `Authorization failed` and the message `Claude Code access has not been granted for this account. Contact your administrator.` She reinstalls the tool and edits her settings, and the same page returns each time.

The cause sits in her Claude Enterprise organization. It has set her role to Custom, and none of the custom roles assigned to her groups grants Claude Code. A person on the Custom role gets access only from those custom roles. For that reason, nothing Hannah changes inside Claude Code resolves the error, and she can stop reinstalling. The role assignment has to be changed by an Owner of her Claude organization.